A smart-home controller on Claude Fable 5.2 does four things between requests. It changes its tool list when a new device pairs, rebuilds the thermostat tool's description, adds a "confirm before unlocking" reminder and strips it next turn, and redraws a device-status block at the end of the history.

Under preserved thinking, the Claude API invalidates every `thinking` block that follows an edit to content already sent. These four habits are exactly the tier 2, or fixable, causes: a tool set changed mid-conversation, a same-name tool's description or schema rebuilt, a per-turn reminder injected then stripped, and tail state re-rendered every turn.

Each is fixed once by the append-only recipe, which leaves sent content untouched. Tools change through `tool_addition` / `tool_removal`, and status goes into new turns. Redefining a same-name tool has an append-only form only under the `inline-tools-2026-09-15` beta.